When all model calls fail after you add your own proxy in front of the Claude API or Microsoft Foundry, check whether it rejects a body field that the self-hosted Claude Managed Agents server adds. The same applies to a model gateway that accepts Claude API requests. The field is absent from calls to Amazon Bedrock, to Claude Models on Google Cloud (Google managed), and to gateways with a different request format. Where it is present, your proxy or gateway has to accept `metadata.user_id`.